**Q: I assumed reviewing a liability cap mostly means checking the dollar figure against our playbook. Is that how Anthropic's vendor-agreement-review skill handles it?**

No. The vendor-agreement-review skill, part of the commercial-legal plugin in Anthropic's claude-for-legal GitHub repository, says "The cap amount is the least important part of the cap." It tells Claude not to reduce the limitation-of-liability clause to a single "check liability cap against playbook" line item. The finding has to state four dimensions explicitly: how direct damages are treated versus indirect or consequential damages, the cap base (which fees the cap is measured against), how the cap interacts with carveouts (claims left above the cap), and the team's playbook position on each dimension. The playbook is the team's set of standard negotiating positions.